A travel-booking startup prototyped its itinerary assistant on the Claude API with Claude Opus 5. Now one developer is moving it to Amazon Bedrock, and she wonders whether the model name in her config file can be copied across unchanged.

It cannot, because Claude Opus 5 has a platform-specific ID on Bedrock:

| Platform | Model ID |
| --- | --- |
| Claude API | `claude-opus-5` |
| Microsoft Foundry | `claude-opus-5` |
| Claude Platform on AWS | `claude-opus-5` |
| Claude Models on Google Cloud (Google managed) | `claude-opus-5` |
| Claude Models on Google Cloud (Anthropic managed) | `claude-opus-5` |
| Amazon Bedrock | `anthropic.claude-opus-5` |
| Amazon Bedrock (bedrock-runtime) | `global.anthropic.claude-opus-5` |

She sets `anthropic.claude-opus-5` for Amazon Bedrock, or `global.anthropic.claude-opus-5` if she goes through bedrock-runtime. Claude Platform on AWS is a separate listing and keeps the plain `claude-opus-5`, as do Foundry and both Google Cloud options.